Farah's first attempt at a custom path finder for Claude Code looked for the search text in a command-line argument and printed its results as a JSON array. The suggestions after `@` weren't what she expected.

A command configured in the `fileSuggestion` setting talks to Claude Code through stdin and stdout. It receives JSON on stdin, with a `query` field that holds what the user has typed so far:

```json
{"query": "src/comp"}
```

The reply is plain text. The command prints file paths to stdout, separated by newlines:

```text
src/components/Button.tsx
src/components/Modal.tsx
src/components/Form.tsx
```

Claude Code shows at most 15 of the paths, however many the command prints. Farah needs to parse `query` from stdin, print one path per line, and finish within five seconds, after which Claude Code stops waiting.